An `inference_hooks_request_denied` entry appears in the Activity Feed each time an Inference hooks request is denied. It is a compliance activity, and it holds the `reference_id` that the organization's AI security server (the HTTPS service that issues verdicts) returned. Because your system supplied that value, you can use it as a join column between the feed's denials and your own verdict records. The feature is limited to Claude Enterprise organizations. While the circuit breaker is tripped, no per-request Inference hooks activities are recorded.